**Where the file's contents go in a Claude API upload request**

When uploading to the Claude API through `POST /v1/files` (the Upload File endpoint), the binary contents travel in one part of a form-data body. That part must be named `file`. A complete curl request to the direct API ends with that form part:

```bash
curl https://api.anthropic.com/v1/files \
    -H 'Content-Type: multipart/form-data' \
    -H 'anthropic-version: 2026-10-21' \
    -H "Authorization: Bearer $ANTHROPIC_API_KEY" \
    -F 'file=@/path/to/file'
```

Its last line, `-F 'file=@/path/to/file'`, is what supplies the `file` body parameter in binary format.